Passing `--scope "org:admin"` to `ant auth login`, in the Claude API's `ant` CLI, asks for that one OAuth scope and nothing else. The flag replaces the scopes that the login would otherwise request, so the resulting token can't call Claude.

```sh
ant auth login --scope "org:admin"   # this token can't call Claude
```

The `--admin` flag (`ant` 1.39.0 or later) adds `org:admin` to the requested scopes instead, unless the profile already stores `org:admin` alone.